An app that wants to act on the user behind its Zoom access token can write `me` where a path would otherwise hold `userID`. With that replacement, `/v2/users/me` takes GET and PATCH, `/v2/users/me/token` takes GET, and `/v2/users/me/meetings` takes GET and POST. The zoom-oauth skill of the Zoom plugin in anthropics/knowledge-work-plugins lists these three endpoints and calls the technique "Me Context".